# Worked Example: Finding the Host and Messaging Them with the Zoom Video SDK for Linux

Suppose a bot has joined a session and needs to send the host a private chat message and a custom command. The calls below follow the singleton-hierarchy guide in the video-sdk skill of the partner-built Zoom plugin (anthropics/knowledge-work-plugins). `video_sdk_obj` is the `IZoomVideoSDK` singleton.

Both `sendChatToUser()` and `sendCommand()` take a user as their first argument, so the bot needs a user object first. Users sit at Level 3 of the hierarchy as `IZoomVideoSDKUser` objects, and the path to them runs through the session. `getSessionInfo()->getMyself()` gives the current user. `getSessionInfo()->getAllUsers()` gives an `IVideoSDKVector<IZoomVideoSDKUser*>*`, which a loop walks with `GetCount()` and `GetItem(i)`.

```cpp
IZoomVideoSDKChatHelper* chat = video_sdk_obj->getChatHelper();
IZoomVideoSDKCmdChannel* cmd = video_sdk_obj->getCmdChannel();
IVideoSDKVector<IZoomVideoSDKUser*>* users = video_sdk_obj->getSessionInfo()->getAllUsers();

for (int i = 0; i < users->GetCount(); i++) {
    IZoomVideoSDKUser* user = users->GetItem(i);
    if (user->isHost()) {
        chat->sendChatToUser(user, "Private message");
        cmd->sendCommand(user, "custom-command-data");
    }
}
```

The loop filters on `isHost()`. The same object also offers `isManager()`, `getUserName()`, `getUserGuid()` and `getAudioStatus()`, which returns an `IZoomVideoSDKAudioStatus*`. Its `GetVideoPipe()` and `GetSharePipe()` methods lead down to Level 4, and both return an `IZoomVideoSDKRawDataPipe*`.

To address everyone, the bot would call the Chat Helper's `sendChatToAll("Hello everyone!")`. `getChatPrivilege()` returns a `ZoomVideoSDKChatPrivilegeType` for checking privileges, and `deleteChatMessage(messageID)` is host only.

Replies arrive in the delegate, the object that implements SDK callbacks. Chat messages come through `onChatNewMessageNotify()`. Custom commands exchanged between participants on the Command Channel come through `onCommandReceived()`.